**Verbatim errors in Claude Code prompts**

Giving Claude Code the error verbatim means pasting the full stack trace into the prompt exactly as it appeared, with no summary in its place. A stack trace is the error output that shows where in the code a failure happened. Three details in it matter most: the exact filename, the line number and the message. Those details are what allow Claude to find the right location in the codebase quickly.